**Glossary with commentary: the two halves of a PDF page in the Claude API**

*Page image.* Every page of a PDF that arrives in a Messages API request is rendered by the system as a picture before the model sees it. This conversion happens for each page of the document. All active Claude models, `claude-opus-5-6` among them, support PDF processing.

*Extracted text.* The system also pulls the text out of each page and supplies it next to that page's image. The model therefore receives a document as text and images combined.

*Visual question.* This is a prompt about something on the page that is not running text, for example "What does the flow diagram on page 7 show?" Such prompts are possible because the page image is part of the input. Charts, diagrams and other non-textual content can all be asked about, and a reply from `claude-opus-5-6` can draw on what is written and what is pictured. PDF support rests on Claude's vision capabilities, so the limitations that apply to other vision tasks apply here too.

*PDF token count.* Two quantities determine it: how much text is extracted in total, and how many pages the file has. A page is charged once for its text tokens and once more for the image tokens of its picture, which means that a page with few words still has an image cost.

*Visual token ceiling.* The image of one page consumes no more than 1,568 visual tokens. The ceiling is the same on every Claude model, since the API fits page images within the limits of the Standard resolution tier. Ten page images together thus use 15,680 visual tokens at most, before any text tokens are added.